The `skipDangerousModePermissionPrompt` key in `~/.claude/settings.json` makes Claude Code skip the warning dialog for `bypassPermissions` mode once it is `true`, which happens when you accept the dialog. To see the dialog again, remove the key from that file or set it to `false`. If the dialog still doesn't appear, check the other settings files where the key can be set.